**Finance wants all our spend on the cloud bill we already pay. Can Claude usage land there too, or does it have to be a separate Anthropic invoice?**

It can land there. Besides the first-party Claude API, Claude is offered through cloud platform APIs on AWS, Google Cloud, and Microsoft Azure. These integrate with the cloud provider's billing and its IAM (identity and access management), and you authenticate with that platform's own credentials. Consolidated cloud billing is one of the cases they suit best, along with existing cloud commitments and specific compliance requirements. Before you commit, check the features you plan to use: both availability and timing differ by platform, and each platform's own page lists what it supports.